**`try`/`except` around Message Batch creation**

A `try`/`except` block guards batch creation in the Claude Cookbook's Message Batches API example of October 8, 2024. The guarded call is `client.beta.messages.batches.create(requests=batch_requests)`, from the `beta` namespace of the Anthropic Python SDK. When it succeeds, the enclosing function returns `response.id`. When it raises an exception, the function prints the error and returns `None`. The function here applies that logic to a list of batch requests passed in as an argument.

```python
import anthropic

client = anthropic.Anthropic()

def create_batch(batch_requests):
    try:
        response = client.beta.messages.batches.create(requests=batch_requests)
        return response.id
    except Exception as e:
        print(f"Error creating batch: {e}")
        return None
```